Protecting agent logs from unauthorized change takes three measures in Anthropic's Zero Trust guide for AI agents. Replication keeps tampering at a single point from altering the record, cryptographic verification checks that the logs are intact, and append-only storage holds what gets written. The guide names the result an immutable audit trail and assigns it to the Enterprise tier of action logging, the middle of its Foundation, Enterprise and Advanced levels.